**The memory tool in the Claude API: scope and trade-offs**

The memory tool (`memory_20250818`) in the Claude API gives an agent structured note-taking in external storage that lasts across context windows. It solves cross-session persistence, letting a later session pick up what an earlier one recorded in `/memories`. Two things are traded away. Every read and write adds tool-call overhead, and the memory is only as good as what the agent chose to save. It does not help with context growth inside a single session, which compaction and tool-result clearing address.